Asking Claude, from inside a Slack group DM, to post a message in a channel, reply there, or add a reaction there won't work, since its posts, replies, and reactions stay within the group DM. Output from a routine follows the same boundary when the routine was set up in that conversation: it appears only there. These limits apply to Claude Tag in every group DM.